**How to complete both Zapier sign-ins with the build-connector skill**

The build-connector skill in Anthropic's small-business plugin treats the Zapier platform and each app behind it (ServiceTrade or QuickBooks, for instance) as separate connections. These are the steps it gives Claude.

*Platform connection*

1. Call `ToolSearch` for `discover_zapier_actions` before anything else. If it doesn't resolve and only an `authenticate` / `complete_authentication` pair shows up, Zapier isn't connected yet.
2. Call the platform's Zapier authentication tool, share the authorization URL it returns, and ask the owner to finish in their browser. The remaining tools then become available automatically.
3. If the redirect page errors out, have the owner retry from the connector's own settings page. Never ask for the callback URL or an authorization code in chat, because that puts a credential in the transcript.

At this point only the Zapier platform is authenticated. No specific app is connected.

*App connection, once per app*

1. Call `manage_zapier_connections` with the app's `selected_api`, the identifier returned by `discover_zapier_actions`. With no existing connection, the call returns an auth URL, which Zapier's error text calls `connectAuthUrl`.
2. Share the URL and ask the owner to confirm once connected. The owner signs in on Zapier's page, never in chat. Nothing can run until they do, so the skill regards this click as the natural consent moment.
3. Call `list_zapier_connections` to find the new `connection_id`.
4. Call `manage_zapier_connections` again, passing that value as `default_connection_id`.

The last call is needed even when the app has a single connection, because no action runs without a default. The skill describes this as Zapier's design: the owner chooses consciously instead of Zapier silently picking among several accounts.